**Choosing a Zoom skill beyond the REST API reference**

Some Zoom integration work is better served by a neighbouring skill in the Zoom plugin for Claude. Building OAuth flows or managing tokens leads to `zoom-oauth`, while implementing webhooks in depth or consulting the event catalog leads to `zoom-webhooks`. Streaming events over WebSockets calls for `zoom-websockets`. Patterns that span Zoom products, along with community repos, belong to `zoom-general`. This mapping is the Related Skills table of `build-zoom-rest-api-app`, the REST API skill of the partner-built Zoom plugin in anthropics/knowledge-work-plugins.